`email_verified` is never part of an ID token from a refresh in signing in with Claude (a Beta Service), even when the refresh's scopes include `email` and the token holds the account's current address. Its absence there says nothing about verification. At every sign-in, store the address and whether the ID token included `email_verified`. After a refresh, compare addresses: a match keeps the status from sign-in, and a different address is treated as unverified.